**Group membership audit: fields and endpoints (Claude Enterprise Admin API)**

A group membership audit verifies that only the right people sit in groups carrying sensitive roles. List the groups and note each one's `id`, `name`, and `role_ids`. For every sensitive group, page through its members and match their emails against the identity provider's roster:

```
GET /v1/organizations/rbac_groups/{rbac_group_id}/members
```

Remove anyone who no longer belongs:

```
DELETE /v1/organizations/rbac_groups/{rbac_group_id}/members/{user_id}
```

For `scim` groups, which the identity provider provisions, make the removal in the provider instead.